**To archive one thread inside a session on Claude Platform on AWS, which IAM action do I grant? And does that grant bring anything else along?**

Grant `UpdateSession`, which authorizes `POST /v1/sessions/{id}/threads/{id}/archive`. It brings along several other writes to an existing session:

- updating the session (`POST /v1/sessions/{id}`)
- sending events (`POST /v1/sessions/{id}/events`)
- adding or changing resources (`POST /v1/sessions/{id}/resources`, `POST /v1/sessions/{id}/resources/{id}`)
- deleting a resource (`DELETE /v1/sessions/{id}/resources/{id}`)

Because these routes map to `UpdateSession` instead of `CreateSession`, `DeleteSession` or `ArchiveSession`, a policy that denies `aws-external-anthropic:Create*`, `Delete*` or `Archive*` still allows them.